The example calls for the beta Delete Environment endpoint identify the workspace in a different place on each cloud platform. Claude Platform on AWS sends it as a header:

```bash
-H "anthropic-workspace-id: $ANTHROPIC_AWS_WORKSPACE_ID"
```

Google Cloud (Anthropic managed) writes both the project and the workspace ID into the URL path:

```
/v1/projects/$ANTHROPIC_GOOGLE_CLOUD_PROJECT/locations/global/workspaces/$ANTHROPIC_GOOGLE_CLOUD_WORKSPACE_ID/invoke/v1/environments/$ENVIRONMENT_ID
```